An engineer prototyped a market-research agent with Managed Agents on the Claude API and never had to think about overflowing history. Production will run on Claude Models on Google Cloud (Google managed), and she wants long runs to keep shrinking their old context there too.

What she relied on was threshold compaction, the automatic summarizing of older context, which is always on in Managed Agents. For the Google managed platform, and for Microsoft Foundry under both Anthropic and Azure hosting, the feature is listed only for the Messages API, in beta, with no Managed Agents entry.

On those platforms she should plan on the Messages API, where compaction is opt-in. Her requests need the `compact-2026-01-12` beta header, a `compact_20260112` edit in `context_management.edits`, and a model that supports the feature on the chosen platform, such as Claude Sonnet 5.5, which is listed on all three.